An administrator at a design agency has labelled the team's projects over several months and can no longer remember which labels ended up on one of them. She wants to see what the project carries right now before she changes anything.

The Claude API has a beta endpoint for this, called Get Project Tags. It belongs to the organization endpoints for app projects, and its job is to retrieve a project's tags. The request uses the GET method, and the project is identified in the path:

```
GET /v1/organizations/apps/projects/{claude_project_id}/tags
```

She replaces `{claude_project_id}` with the ID of the project she is checking. Because the path holds one project ID, each call retrieves the tags of that one project. The same path also serves the Update Project Tags endpoint, which uses POST, so the method decides whether she reads the tags or changes them.